`DIR/result-so-far.md` is a file written during a run of the math-proof plugin's siege skill, where DIR is the run directory. It comes into play when the judge raises the goal, meaning it replaces a proved goal with a more significant statement. At that point the skill has the orchestrating Claude Code session do two things: tell the user, and copy the proved result into this file.